**Refactoring log: taking a Claude script from blocking calls to asyncio in Python**

The starting point is a script built on the Anthropic Python SDK's synchronous `Anthropic` client, running on Python 3.10, which is the minimum version that the SDK accepts. Projects coming from a 0.x release should first go through the breaking changes in the v1 migration guide, kept in the anthropics/anthropic-sdk-python GitHub repository.

**Change 1: swap the client.** `AsyncAnthropic` is the asynchronous client. The request is awaited inside a coroutine, and `asyncio.run(main())` starts it.

```python
import asyncio
from anthropic import AsyncAnthropic

client = AsyncAnthropic()


async def main() -> None:
    message = await client.messages.create(
        max_tokens=1024,
        messages=[{"role": "user", "content": "Hello, Claude"}],
        model="claude-opus-5-6",
    )
    print(message.content)


asyncio.run(main())
```

**Change 2: stream the response.** The SDK streams over Server-Sent Events (SSE). Adding `stream=True` makes the call return events. A synchronous script reads them with `for event in stream`, and the async version awaits the call and then loops with `async for`.

**Change 3: switch the HTTP backend.** Requests go through `httpx2` unless another backend is chosen. For better async performance and concurrency, run `pip install "anthropic[aiohttp]"` and pass `DefaultAioHttpClient()` as `http_client`.

Changes 2 and 3 together produce this version:

```python
import asyncio
from anthropic import AsyncAnthropic, DefaultAioHttpClient


async def main() -> None:
    async with AsyncAnthropic(http_client=DefaultAioHttpClient()) as client:
        stream = await client.messages.create(
            max_tokens=1024,
            messages=[{"role": "user", "content": "Hello, Claude"}],
            model="claude-opus-5-6",
            stream=True,
        )
        async for event in stream:
            print(event.type)


asyncio.run(main())
```

The client is now opened with `async with` inside `main()` instead of at module level.